**`gcloud beta container clusters update --enable-agent-sandbox`**

This `gcloud` command activates the Agent Sandbox add-on on a GKE cluster, the second step in a new install of the latest self-hosted Claude Managed Agents release.

```bash
gcloud beta container clusters update <cluster> --enable-agent-sandbox
```

The step before it is to bring the cluster to 1.36.3-gke.1767000 or later, where that is possible. A cluster whose add-on was already on needs a check of whether migration is required, and that applies even when it has no sandboxes. A cluster left on an earlier version needs automatic upgrades held, and its sandboxes migrated after the install and before the hold ends.